Seeing the output of an existing TRES Finance rollup rule, meaning the consolidated entries it created from repetitive sub-transactions, takes two filters together. One restricts sub-transactions to the rollup types, and the other supplies the rule's id:

```graphql
subTransaction(type_In: ["rollup","rollup_fee"], typeId: "<rule_id>")
```

Without a rollup `type` beside it, the second argument does not mean a rule id. The tres-rollup-rules skill of the TRES Finance plugin for Claude Code attaches that condition to `typeId`.